**Decision guide: generating office documents with Claude for an Azure customer**

A reporting team buys its cloud services through Azure and wants Claude to turn monthly figures into slide decks and spreadsheets. Four questions shape the plan.

*Can Claude be billed through Azure?* Claude in Microsoft Foundry launched on November 18, 2025, bringing Claude models to Azure customers with Azure billing and OAuth authentication. The launch covered the full Messages API: extended thinking, prompt caching in both 5-minute and 1-hour forms, PDF support, the Files API, Agent Skills and tool use.

*Which feature handles the file formats?* Agent Skills fit this job. They launched in beta (`skills-2025-10-02`) on October 16, 2025 as organized folders of instructions, scripts and resources that Claude loads dynamically to carry out specialized tasks. Skills came with a prerequisite, which was that the code execution tool had to be enabled.

*Should the team use a prebuilt Skill or write one?* The initial release offered both kinds. Anthropic-managed Skills covered PowerPoint (.pptx), Excel (.xlsx), Word (.docx) and PDF, so decks and spreadsheets already had a match. The team's own reporting workflow suits a custom Skill, the kind that packaged domain expertise and organizational workflows and was uploaded through the Skills API at the `/v1/skills` endpoints.

*Does news about another cloud apply here?* Platform announcements name the platform that they cover. On November 21, 2025, three days after the Foundry launch, search result content blocks became available on Amazon Bedrock with no beta header required. That change concerned Bedrock, so it tells this team nothing about Microsoft Foundry.